"Plays" are the core of Anthropic's AI-native SDLC playbook. They are modular and grouped into six non-linear stages of the software development lifecycle (SDLC): Plan, Design, Build, Test, Deploy and Maintain. Each play covers what changes, getting started, concrete implementation steps, governance considerations and how to measure whether it worked. A play names its dependencies under "Prerequisites", so the order of adoption is not the same as the stage order. An organization can start with any play that depends on no other.